Race organisers at a running club want Claude to sort finishing times into age groups. The volunteer who maintains their TypeScript app has been pasting rows from the timing file into chat messages, and he would prefer to hand over the file itself.

Claude Managed Agents accepts input files, and the first step is an upload. A session, meaning one run of an existing agent in an environment, refers to a file by its ID, so the file must be uploaded before the session can point to it. The call sits in the TypeScript SDK's beta namespace:

```typescript
import fs from "fs";

const file = await client.beta.files.upload({
  file: fs.createReadStream("data.csv"),
});
```

The returned `file.id` is the value to keep. He passes it as `file_id` in the `resources` array of `client.beta.sessions.create`, which mounts the timing data for the agent.